`100.64.12.0/22` is an example of a Kubernetes Service range outside RFC 1918, the kind of legitimate range that can trigger `IP validation failed` in the log of `mcp-proxy`, the Claude Enterprise MCP tunnel stack's proxy. The remedy keeps IP validation on and lists the narrowest covering range in `upstream.allowed_ips`. Each private range that other servers use goes in too, since the list replaces the default ranges.

```yaml
upstream:
  allowed_ips:
    - 10.0.0.0/8
    - 100.64.12.0/22
```

Allow an address only if it's legitimate.